**Q: I run a small nonprofit and we're launching a skills training program for career changers. Can Claude help with the planning paperwork, or is it just going to give me a wall of text?**

You can ask Claude for a program design toolkit delivered as an Excel workbook with multiple sheets. Every sheet is usable by itself, so you could work from the logic model or the budget alone, but the sheets also connect to form a single integrated framework for the program. The format fits your situation well: it works for skills training for career changers, and also for workforce reentry programs and apprenticeship pipelines. The finished workbook gives you a structure to guide implementation and material for demonstrating the program's impact to funders.